**Questions and answers about `/claude-api build-eval`**

*Which command builds an eval for a Claude-powered application?*

The `claude-api` skill handles this through `/claude-api build-eval`. An eval here means inputs that are run through the app and outputs that are graded. The command starts an interview in which the assistant asks questions and collects approvals.

*What does text typed after the command do?*

It is read as the answer to the interview's first question, namely what the user wants to measure. The assistant confirms that answer and does not ask from scratch. For example:

```
/claude-api build-eval accuracy of the invoice field extractor
```

*Will the result be a written evaluation plan?*

No. The command aims at an eval that runs, that the user trusts, and that could be used to decide whether to deploy. A document about evals does not meet that goal.

*Is there a required layout for the eval?*

There is none, and the precise shape is a secondary concern. Far more depends on two judgments by the person who owns the app: that the inputs are the cases they care about, and that the grades measure the right thing.

*Where are the prompts and the score for each case?*

They are in `report.html`. The workflow prefers to keep chat updates down to that file's path and a one-line headline. A specific case or two is called out in chat only when it should be examined ahead of the others, so anyone who wants to inspect individual cases opens the report.